Rate limits on the IP allowlist endpoints of the Claude Admin API (beta) are set for each organization: 300 read requests per minute and 60 write requests per minute. They are separate from the rate limits of other Admin API endpoints. A write counts toward the limit even when it changes nothing in the list. Going over returns status 429, and the `retry-after` header gives the time to wait before sending again.